Extracting data from complicated file formats and carrying out complex transformations were the abilities that stood out when Benchling tested various models on complex scientific documents. One model could understand those formats and handled transformations the others couldn't, said Ashu Singhal, co-founder of the biotech R&D platform. The model Singhal named in Anthropic's case study was Claude 3.7 Sonnet.